No more than 100,000 inference calls can be returned for a single local session in the Claude Compliance API. For a session beyond that size, the messages endpoint delivers the earliest calls up to the cap and stops short of the session's end. The last-call time in `updated_at` becomes a lower bound, and the list and retrieve endpoints may report different values for it. Such sessions are flagged with `truncated` set to true; every session within the bound keeps the default, false.